Breaking out of an event loop too early can lose an agent's reply on a self-hosted Claude Managed Agents server. Two events tempt a client to quit when it shouldn't. One reports an error, yet the server may retry the failed model call and finish the turn, so on `session.error` show the message and read on. The other is `session.status_idle` with a `stop_reason.type` of `requires_action`, which marks a pause for a tool call. The exits are any other `session.status_idle` event and `session.status_terminated`.